Removing Claude's option to reply without a tool is possible on models such as Claude Opus 5. You either name the tool to call or require that some tool be called and leave the selection to Claude. The request errors if manual extended thinking is on, and Claude Opus 5.6, Opus 5.5, Sonnet 5.6, Sonnet 5.5, Fable 5.2, Fable 5.1, Mythos 5.2 and Mythos 5.1 return a 400 error for it. The Claude API calls this forced tool use, set through `tool_choice` with type `tool` or type `any` respectively.